**Can Cowork rerun my renewal audit automatically before the Monday forecast call?**

Yes. Claude Cowork has scheduled tasks, and you can create one in two ways: type `/schedule` in the prompt, or open Scheduled in the Cowork sidebar. For a weekly renewal audit, the prompt can read:

```
/schedule Every Monday at 7am, rerun the renewal risk audit on the current 90-day book, refresh the artifact, and DM me any account that moved to red since last week.
```

On that schedule, your customized audit skill rescores the 90-day renewal book on usage, sentiment, and open commitments. It refreshes the artifact, the shared link that leadership opens, and DMs you the accounts that newly turned red.